MCP TypeScript SDK V2 is the SDK version that the Model Context Protocol (MCP) Inspector V2 Working Group plans to adopt inside Inspector Core, the shared-code architecture behind the Inspector front-ends. Adoption is to happen once SDK V2 is available. The charter adopted on 2026-04-11 listed the item as Blocked, gated by the TypeScript SDK Working Group, with Bob Dickinson as owner.